**Connector verification in Claude's Connectors Directory**

The Connectors Directory lists services that Claude can connect to, and its entries fall into two groups. Anthropic verifies some of them, and the others are community connectors, so a listing in the directory doesn't by itself mean that Anthropic verified the connector. A connector that a person adds on their own, such as a custom connector added by the URL of a remote MCP server, connects Claude to an unverified service.